**Callback checks in Sign in with Claude: the order**

The callback check is Step 2 of Sign in with Claude (beta), and it confirms that the redirect from `auth.claude.com` answers a request your back end made. It applies to every callback and runs in a fixed sequence:

1. `state`
2. `iss`
3. whether `error` is present

A `state` or `iss` that is absent or wrong ends the sign-in. The back end then redirects the browser to an error page, which keeps the one-time code from remaining in the address bar.